An architect spent time last week explaining her colleagues' nicknames and project codenames to Claude, and she hesitates to run setup again in case the questioning starts over. With the `start` skill (`/start`) of Anthropic's productivity plugin, it doesn't, provided her memory files are in the working directory.

The skill looks for `CLAUDE.md` (working memory) and `memory/` (the deep memory directory). It treats their absence as a fresh setup, and only in that case does Claude begin the memory bootstrap workflow, in which it learns the user's shorthand from their task list. The bootstrap comes after the dashboard step, and the skill labels it "First Run Only". If memory is already initialized, as it is for the architect, the skill's notes say that it "just opens the dashboard".